**We've run a tool loop on the Claude API in production for a long time and now want to enable thinking. What changes on our side?**

Thinking works inside a tool loop, and the new responsibility is that your application has thinking blocks to send back to the API. These are the blocks in a response that represent Claude's reasoning, so make sure the code that builds the next request doesn't lose track of them.

Review your token limits as well. `max_tokens` is a hard limit on thinking and text together, and each request of a tool loop has its own. A value that's too low cuts off the answer. For the loop as a whole, a task budget tells Claude how many tokens it has, but it's a target and not a cap.